Claude 1.3 and Claude Instant are two Anthropic models that were among the first foundation models offered to Amazon Web Services (AWS) customers through Amazon Bedrock. They were available when Amazon Bedrock, a fully managed service that exposes foundation models via an API, launched in April 2023. Anthropic recounted this in its August 23, 2023 announcement that Claude 2 had also become available on the service.